**Q: Our directory group synced to Claude for Government over SCIM. How do I get its members into an organization, and who will be left out?**

As a tenant administrator, add a provisioning rule that covers the group on the Identity and access page. Provisioning rules match synced directory groups and choose the organization for their members.

Expect these effects and exceptions:

- A group member who already has an account in another organization can be moved by the rule, unless they are a Primary Owner.
- An account that is in no organization, such as the tenant's first administrator, is not placed.
- People whose email domain you haven't verified are not placed.
- People whose mapped seat tier has no free seats wait for one.